**Q: I already set my language in the Claude app, so if I just start speaking German in voice mode it should pick that up automatically, shouldn't it?**

It won't. According to Anthropic's July 23, 2026 announcement, Claude does not automatically detect your language in voice mode. To switch from English, you either tell Claude out loud which language you want or select it from the language picker in voice settings. Your earlier language settings also do not carry over, so you need to set the language specifically for voice mode. German is among the languages that voice mode supported on every plan as of that update.